**Self-contained scripts in Agent Skills**

A self-contained script is a file in an Agent Skill's `scripts/` directory that declares its own dependencies inline. It is the approach to take when a skill needs reusable logic. Because the dependency list lives in the script, the agent can run it with one command, and the skill needs neither a separate manifest file nor an install step. Python, Deno and Bun are among the options with support for this.

```bash
uv run scripts/extract.py
```